A gardening-advice app chats with users about their plots over many turns, and its developer wants each request checked against the one sent just before it, to see when the reusable opening of the prompt changed. Her first attempt keeps a local copy of every payload and diffs them by hand.

Cache diagnostics, a stable feature on the Claude API and on Claude Models on Google Cloud (Anthropic managed), performs that comparison for prompt caching. Every request includes a `diagnostics` object whose `previous_message_id` names the response to compare against. On the opening turn the value is `null`, which opts in when nothing precedes it. From then on, each turn passes the `id` of the response immediately before, so the value moves forward with the conversation.

```python
# First turn
diagnostics={"previous_message_id": None}

# Second turn, where r1 is the first response
diagnostics={"previous_message_id": r1.id}
```

These are arguments to `client.beta.messages.create` in the Python SDK.